An animation studio's administrator, Noor, marked a folder named `/data/assets (final)` as off-limits for edits. A shell command that Claude ran on the Linux render host wrote into it anyway.

She had set `mode` to `ro` on an `allowedWorkspaceFolders` entry, which Claude Desktop 2.31226.0 or later supports for SSH remote sessions on Linux and macOS hosts. Where Claude Code's sandbox runs on the host, it keeps commands from Claude's Bash tool from writing under that path. The sandbox doesn't cover a path containing one of `* ? [ ] ( ) { } | +` or a double quote, and her parentheses qualify. It also doesn't cover commands listed in `sandbox.excludedCommands`, and it may not stop commands in a folder listed through a symbolic link. Noor should use a path without those characters, list the real path, and keep it outside writable entries.